Not every mistaken removal from an organization's IP allowlist can be undone by sending the range again. When a script using the Claude Admin API (beta) omits an existing range from its replacement list, that range is gone, and restoring it is not possible if the range exceeds the allowlist limits. Reading the list first and carrying its ranges into the write avoids the accidental loss.